**Can I pull old prompt text out of the Inference hooks system to review what my server denied last month?**

No, the Inference hooks system has no such copy. It doesn't retain prompt or response content. What it stores for your Claude Enterprise organization is the hook configuration plus metadata about hook activity, such as verdicts (your AI security server's allow or deny answers), timestamps and request identifiers.

Storage by the product is a separate matter. The Claude product in use stores prompts and responses under its own data retention rules, whether hooks are on or off. On claude.ai, for example, a message that a hook blocks stays in the conversation.